While adjusting a stylesheet in the Code tab of Claude Desktop, a designer looks for a button to store his change and finds none. He would also prefer that half-finished experiments not be written until he decides.

No button appears because edits in the file pane, the built-in file editor, save on their own by default. To take control, he opens the pane's **⋯** menu and unchecks **Auto save**. From then on, after changing a file, he clicks **Save** to write the edits or **Cancel** to revert them.

The pane may also warn him that the file changed on disk. The warning itself offers the choice: he can save his edits over the version on disk, or discard his edits.